**`file_id` as the source of a cited document (Python)**

`file_id` points a `document` block at a file already uploaded through the Files API, so the same document can serve many Claude API citation requests after a single upload. Its value is the `id` that the upload returns. In the block's `source`, `type` is `"file"`. Plain text and PDF documents can both be referenced this way.

```python
{
    "type": "document",
    "source": {"type": "file", "file_id": file_id},
    "title": "Document Title",
    "context": "Context about the document that will not be cited from",
    "citations": {"enabled": True},
}
```